A Docker Compose restore of self-hosted Claude Managed Agents uses two terminals: the original one, and another configured as a client of the server for correcting restored records. When it is time to bring up the sandboxes, restart your stopped workers and return to the original terminal. The client terminal's variables would otherwise reach the server. The remaining services of the stack come up with this command:

```bash
docker compose up --build -d
```